**Application Default Credentials and the project they may report**

Application Default Credentials, Google's mechanism that gives the beta SDK clients their access token, can also provide the project ID for Claude Models on Google Cloud (Anthropic managed). This happens when neither `ANTHROPIC_GOOGLE_CLOUD_PROJECT` nor `GOOGLE_CLOUD_PROJECT` is set. The fallback is conditional: it works only when the credential type carries a project. With a credential type that has none, supply the project through one of the two variables or through the constructor.